**`claude --teleport` and the repository check**

`claude --teleport`, which pulls a Claude Code cloud session into your terminal, must be run from a checkout of the same repository as the session, not a fork. From a checkout of a different repository, Claude Code shows an error naming both the session's repository and your checkout's. If it can't parse your remote into a hostname, for example with an SSH host alias like `git@work:owner/repo.git`, it asks you to confirm and accepts the checkout when the remote's owner and repository name match the session's repository.